An app polling Zoom for a device-flow token must decide whether to wait, back off, start over or stop. It waits and polls again at the interval when the user has not yet authorized (`authorization_pending`). It adds 5 seconds to the interval when it polls too fast (`slow_down`). It requests a new device code when the 15-minute code has lapsed (`expired_token`). It does not retry when the user denies authorization (`access_denied`). The Zoom plugin's zoom-oauth skill, in anthropics/knowledge-work-plugins, lists these polling responses.